After you rotate the mTLS client certificate, your telemetry collector keeps being presented with the old one until Claude Code is restarted. The reason is that the component sending telemetry sticks with the certificate it loaded the first time it was used. That component is the set of OTLP telemetry exporters in Claude Code, and a restart is what gives them the new certificate.